**Extraction limits for `archive` plugins in Claude Code**

Extraction limits apply after Claude Code has downloaded the zip for a plugin whose marketplace entry uses an `archive` source. The install fails when the zip exceeds any one of them:

- **Entries**: 100,000 files and directories
- **File size**: 512 MiB for any one file, uncompressed
- **Total size**: 1 GiB uncompressed
- **Compression ratio**: uncompressed content 50 times the size of the zip